**Can't find `request-id` when calling Claude with the OpenAI client**

*I know the Claude API puts its request ID in a `request-id` header, so I wrote my logger around that. Now I'm running tests through the OpenAI SDK, and I'm unsure which header to capture.*

Capture `x-request-id`. In the OpenAI SDK compatibility layer, the Claude API feature that accepts requests from official OpenAI SDKs, `x-request-id` is fully supported and holds the Claude API request ID. It takes the place of the `request-id` header your logger was written for. So for OpenAI SDK traffic to `https://api.anthropic.com/v1/`, point the logger at `x-request-id` to record the ID.